"Always on" and "beta" both describe session threads, the per-agent threads of a multiagent session in Claude Managed Agents. The Managed Agents API always has them on, yet no model has them out of beta. Experimental features and new model capabilities are reached through beta headers until they become part of the standard API, and the one that session thread requests must carry is `managed-agents-2026-04-01`.